**What type comes back when I get a session thread on Bedrock?**

*Return type for the Bedrock "get thread" call in Managed Agents?*

You get a `BetaManagedAgentsBedrockSessionThread` object. That is the return value of the Get Session Thread (Amazon Bedrock) endpoint, `GET /anthropic/v1/sessions/{session_id}/threads/{thread_id}`, in the Claude API's beta Managed Agents interface.

The object stands for an execution thread within a `session` on Amazon Bedrock. In the documented example response, its JSON carries `"type": "session_thread"`, together with the thread's `id` and the `session_id` of the session that holds it.